**Getting the system account picker on Windows and Mac laptops**

An endpoint engineer with a mixed fleet wants staff to choose their work account from the operating system's picker when linking Claude Desktop to Microsoft, instead of being sent to a browser.

That is brokered sign-in for the Microsoft 365 connector in Claude for Government. The Entra app registration needs the broker redirect URIs and **Allow public client flows** set to **Yes**. Each device has its own conditions:

- **Windows:** the device is Entra joined, Entra hybrid joined or Entra registered.
- **macOS:** the Mac is enrolled in device management and registered in Entra ID, and **Intune Company Portal** is installed. Device management must also deploy an **Extensible SSO** configuration profile of type **Redirect** pointed at the Microsoft Enterprise SSO plug-in.

The macOS broker redirect URI, `msauth.com.anthropic.claudefordesktop://auth`, goes under **Mobile and desktop applications**. Without an available broker, Claude Desktop uses browser sign-in automatically.